**From an idea to a shopping cart in Claude**

Turning an idea into a shopping cart is the first benefit named on a French-language listing in the Claude marketplace: "Planifiez sans effort : transformez une idée en panier, en un instant" ("Plan effortlessly: turn an idea into a cart, in an instant"). The starting point can be a recipe the user has in mind, an event coming up, or a complete grocery run, and the user puts it to Claude as a request. This description belongs to the Carrefour plugin.